**Q: I'm new to testing Agent Skills and have a pile of pass/fail results from my runs. Which ones show me what the skill is really doing for me?**

Look for the assertions that pass when the skill is loaded and fail when it isn't. Assertions are the verifiable statements you grade each output against, such as "Both axes are labeled", and every test case is run both with the skill and without it as a baseline. A check that flips from FAIL to PASS marks a place where the Agent Skill is clearly adding value. Study these cases until you understand why the result changed: identify which of the skill's instructions or scripts made the difference.